Aiko, a technical writer, fixed several help pages in her team's private GitHub repository and then noticed she had been editing on the default branch. She usually asks an engineer to sort out branches and pull requests for her.

Claude Code's `/ship` command (v2.1.333 or later for GitHub, with the GitHub CLI signed in) covers this. Before Claude reviews the change, `/ship` can commit her changes, push the branch, and open the pull request as her. When run on the default branch, it makes a new branch and switches her checkout to that branch, so her clone ends up on the new one.

It can commit all uncommitted changes, new files included, so Aiko runs `git status` first. `/ship` doesn't commit in a public repository, or when an uncommitted file's name suggests a secret, such as `.env`.